To keep a history-editing agent from hitting 400s on Claude Mythos 5.2 or Claude Fable 5.2, one request setting works. Leaving things at the default does not, since both models enforce the preserved-thinking prefix check (the test for edits before a replayed `thinking` block) for all accounts and offer no record-only `thinking_mismatch_allowed` outcome. Past success on Claude Fable 5.1 proves little, because that model may or may not return a 400 for such an edit. The value that lets the Claude API request through is `"drop_block"`, set on `prefix_mismatch_behavior`.